**Identifying and authenticating Claude Code on Claude Platform on AWS**

Every request from Claude Code to Claude Platform on AWS carries an `anthropic-workspace-id` header. Its value comes from a mandatory environment variable, `ANTHROPIC_AWS_WORKSPACE_ID`. For authentication, a workspace API key created in the AWS Console goes out as `x-api-key` and wins over AWS SigV4 when it is supplied. Claude Code reads that workspace key from the environment variable `ANTHROPIC_AWS_API_KEY`.